**`client.files.delete(file_id)`**

`delete` on `client.files` is the Claude Python SDK call that takes a file out of your workspace in the Claude Files API. It needs only the ID of the file to remove.

```python
client.files.delete(file_id)
```

Deletion is permanent: a deleted file cannot be recovered. The file becomes inaccessible through the API shortly afterward, though it may persist in Messages API calls that are still active and in their associated tool uses.